**A hard classification task whose result must be machine-readable**

Consider a Claude API pipeline that sorts ambiguous support tickets and passes each result to a JSON parser. The parser can't handle prose, yet the decision benefits from reasoning. Both needs fit in one request: Claude reasons in its thinking, and the text block that the parser reads holds nothing except JSON. The setting that produces the JSON-only text block is `output_config.format`, and it is supported together with `thinking`.